**We'd like to reply 202 Accepted to Managed Agents webhooks, since we hand the work to a background job. Will Anthropic count that as received, or does it want a particular code?**

A 202 counts. Any HTTP response in the 2xx range acknowledges a Claude Managed Agents webhook delivery, and no specific code within that range is required. 200, 202 and 204 all qualify, so pick whichever describes your endpoint best. A Python Flask route can acknowledge with an empty body:

```python
return "", 202
```

Give a 2xx to duplicates as well. When the payload's top-level `id` shows that you have already handled the event, skip the work and acknowledge the delivery. A request that fails signature verification can get a 400 instead.